Delegation to listed subagents, with no workflow runs, no self-defined subagents and no advisor model, is the feature set on one of the platforms that offer multiagent orchestration in Claude Managed Agents (beta). The restriction there lies in the type, not the models: all models have beta access, while `coordinator` is the only accepted `multiagent` type and `multiagent_20261001` is unavailable. Advisor models, which `coordinator` agents can otherwise consult for guidance, are missing too. That platform is Amazon Bedrock.